**Q: I went looking for a way to restrict file and network access in the MCPB manifest and found nothing. Does that mean the server runs with all of the user's privileges?**

Yes, that reading is correct. MCPB, which packages a local stdio MCP server with its runtime, has no `permissions` block in its manifest. There is no manifest-level scoping of the filesystem, the network or processes, and the server runs with full user privileges. Any boundary you want has to be enforced in your tool handlers, meaning the server code that carries out each tool call. The `build-mcpb` skill in the `mcp-server-dev` plugin covers this in its `local-security.md` file.